**The pre-resize workflow in four steps (Python)**

Pre-resizing is the most reliable route to usable coordinates from the Claude API. Scale the image to the size from Anthropic's `resized_size` helper, using your model's tier limits. Send it unpadded, since Claude pads images itself and padding doesn't move the origin. Ask explicitly for pixel coordinates. Apply them to the sent image unconverted.

```python
import math


def count_image_tokens(width: int, height: int) -> int:
    return math.ceil(width / 28) * math.ceil(height / 28)


def resized_size(
    width: int,
    height: int,
    max_edge: int = 1568,
    max_tokens: int = 1568,
) -> tuple[int, int]:
    def fits(w: int, h: int) -> bool:
        return (
            math.ceil(w / 28) * 28 <= max_edge
            and math.ceil(h / 28) * 28 <= max_edge
            and count_image_tokens(w, h) <= max_tokens
        )

    if fits(width, height):
        return (width, height)
    if height > width:
        resized_h, resized_w = resized_size(height, width, max_edge, max_tokens)
        return (resized_w, resized_h)

    aspect_ratio = width / height
    lo, hi = 1, width
    while lo + 1 < hi:
        mid = (lo + hi) // 2
        if fits(mid, max(round(mid / aspect_ratio), 1)):
            lo = mid
        else:
            hi = mid
    return (lo, max(round(lo / aspect_ratio), 1))
```